A developer working with Claude in Amazon Bedrock may prefer help from a community over a direct customer support inquiry to AWS Support or an AWS account manager. Community-based support of that kind is available on the AWS side, and the destination for it is called AWS re:Post.